**File attachments in Claude for Google Workspace**

Files and images can be attached to messages in the Claude for Google Workspace sidebar, the beta extension for Google Docs, Sheets, and Slides. Claude reads these reference files alongside the file you have open. Three limits apply: a message can carry up to 20 files, each document can be up to 30 MB, and each image can be up to 10 MB.